# Refused requests in a Claude batch get no server-side fallback

When a request in a batch of Claude Messages requests is refused, retrying it takes some approach other than server-side fallback, because that feature does not extend to batches. A request copied from a synchronous integration must drop the setting before it is batched. The parameter to remove is `fallbacks`, which the Message Batches API rejects with a validation error.